**Reconciling groups across several linked organizations**

A team that compares group membership with an outside system of record may have several organizations linked under one parent. It does not need a credential per organization: a single Compliance Access Key covering the parent brings back data from all the linked organizations below it. That also holds for reporting dashboards and for the initial user lists in eDiscovery. The data for all three jobs comes from the directory endpoints of the Claude Compliance API.